The Tableau plugin for Claude, made by Tableau, has tools for both views and custom views.

- View tools: `list-views`, `get-view`, `get-view-data`, `get-view-image`
- Custom view tools: `list-custom-views`, `get-custom-view-data`, `get-custom-view-image`

The two groups run in parallel, since each has a list tool, a data tool and an image tool. The view group has one further tool, `get-view`, which brings it to four against three for custom views on the Claude marketplace listing.